To turn a customer's approval code into a Linked billing connection ID and tokens, send seven JSON fields by HTTP POST to `https://auth.claude.com/v1/oauth/token`. No SDK covers `auth.claude.com`, so Python code for this beta Claude Platform OAuth step can call `httpx2.post`; `httpx2` ships with the Anthropic SDK. The `state` check with `secrets.compare_digest` comes before the call.

```python
import secrets
import httpx2

def exchange(params, state, code_verifier, redirect_uri, client_id, assertion):
    if not secrets.compare_digest(params.get("state", "").encode(), state.encode()):
        raise ValueError("state does not match")
    if params.get("iss") != "https://identity.anthropic.com/users":
        raise ValueError("iss does not match")
    if "error" in params:
        raise PermissionError(params["error"])
    return httpx2.post(
        "https://auth.claude.com/v1/oauth/token",
        json={
            "grant_type": "authorization_code",
            "code": params["code"],
            "code_verifier": code_verifier,
            "redirect_uri": redirect_uri,
            "client_id": client_id,
            "client_assertion_type": "urn:ietf:params:oauth:client-assertion-type:jwt-bearer",
            "client_assertion": assertion,
        },
        timeout=10,
    )
```